**Q: Building a call-quality overlay. Which stats structs in the Zoom Video SDK for Windows have latency and packet loss, and which have bps?**

Latency and packet loss live in the two session structures. `ZoomVideoSDKSessionAudioStatisticInfo` holds `frequency`, `latency`, `Jitter`, `packetLossAvg` and `packetLossMax`. `ZoomVideoSDKSessionASVStatisticInfo` holds `frame_width`, `frame_height`, `fps`, `latency`, `Jitter`, `packetLossAvg` and `packetLossMax`. `Jitter` has a capital J in both, and the two packet loss fields are `float` while the rest are `int`. The `bps` field is in a different pair: `ZoomVideoSDKVideoStatisticInfo` and `ZoomVideoSDKShareStatisticInfo` each hold `width`, `height`, `fps` and `bps`. These layouts are given in the Windows API reference of the partner-built Zoom plugin in Anthropic's knowledge-work-plugins repository.